**Design note: Claude Code, Claude Platform, or both**

*Context.* A two-person engineering team plans to add a Claude-powered feature to its web application. One engineer proposed Claude Code and the other proposed Claude Platform. This note records why the team treats them as answers to two separate questions.

*Question 1: how will we build the software?* Claude Code is for building software with Claude. It covers planning, writing, debugging, and shipping, and it is used wherever a developer codes. The team will use it while developing the application.

*Question 2: how will Claude appear inside our product?* That job belongs to Claude Platform, which exists for building Claude into one's own products. With the API, Claude Console, and MCP, it takes developers from a first call through to production. The feature that customers use will be built on it.

*Decision.* Adopt both. Claude Code is the tool the engineers work with, and Claude Platform is what the shipped feature runs on.

*Preparation.* Designing the feature well requires realistic expectations of a large language model. Before writing the specification, both engineers will take "AI capabilities and limitations", a course at Claude Academy (academy.claude.com). Its goal is an accurate mental model of what large language models can and cannot do. Five topics are covered:

1. Next-token prediction
2. Knowledge
3. Working memory
4. Steerability
5. Context limits

The engineers will review the draft specification against these five topics once they have finished the course.